**`thread_fingerprint_mismatch` names the fields that differ**

`thread_fingerprint_mismatch` is a 400 error on message threads, a beta feature of the Claude Messages API. It means that a fixed field, one that must keep the same value for the life of the thread, was sent with a value other than the one stored with the thread. The error message lists the fields involved. Either send those fields unchanged on every turn, or start a new thread if one has to change.